**Can I work on my Vapi voice agents from inside Claude?**

Yes. The Claude marketplace lists a plugin called Vapi, at claude.com/marketplace/plugins/vapi, and its stated purpose is to let you build, test and manage Vapi voice AI agents from Claude. Those three verbs cover creating an agent, trying it out and looking after it once it exists. The plugin has two parts: the Vapi connector and a set of skills on Vapi topics such as assistants, prompts, phone numbers and simulations. One condition is worth knowing before you start: the listing says that calls placed through the connector need your approval.